"LOC with Claude Code" is a summary metric in the Claude Code analytics dashboard for Claude for Teams and Claude for Enterprise. LOC stands for lines of code, and the metric totals the lines across all merged PRs that were written with Claude Code assistance. Only "effective lines" count, defined as lines with more than 3 characters after normalization. The figure depends on contribution metrics, a public beta that uses GitHub integration.